The IONOS Cloud MCP plugin, listed in the Claude marketplace for inspecting and managing IONOS CLOUD infrastructure via MCP, comes with a connector. Under "What's included," the marketplace page shows an item named IONOS Cloud, labels it a Connector, and marks it "Runs on your computer." The connector in this plugin thus operates on the user's own machine.